**Conversation: picking an advisor model for a Claude Sonnet 5.6 agent**

*Priya:* Our Claude Managed Agents (beta) agent runs on `claude-sonnet-5-6`. I want to give it an advisor, the model its primary thread can consult mid-turn, and log the advice.

*Marco:* The default choice is Claude Opus 5.6:

```python
"advisor": {"type": "enabled", "model": "claude-opus-5-6"},
```

The log won't contain the advice, though. That model is a redacted advisor, so each client surface gets `[{"type": "redacted"}]` as the message content.

*Priya:* Does the agent lose it too?

*Marco:* No, the agent reads the full advice server-side. Just don't send that block back in an event of ours. Clients can't send `redacted` blocks, and the event gets a 400.

*Priya:* Is there a flag for readable text?

*Marco:* It's the advisor model's policy, and it mirrors the result variants of the advisor tool on the Messages API. A model that returns plaintext there delivers readable text in a session. `claude-opus-4-8` does, but it's valid only when the agent's own model is `claude-opus-4-8` or below. Agents on Claude Sonnet 5.5 and later pair only with redacted advisors. In either variant, the advisor's thinking is never surfaced.

*Priya:* What do we see, then?

*Marco:* Tokens. Consultations are billed at the advisor model's rates, and they show in the advisor thread's usage and in the session's totals. Prompt caching on the advisor side is automatic, so there's nothing to set.

*Priya:* And if a consultation fails?

*Marco:* The turn doesn't fail with it. The agent gets a generic notice and keeps going.